**Signals from login, checkout and account creation**

Login, checkout and account creation are examples of the highest-risk pages and actions on a site. At such points, device intelligence signals can be collected, among them VPN usage, browser tampering, bot detection and visitor behavior. The platform that says it captures these signals is Fingerprint, as described in its Claude marketplace listing, and the Fingerprint MCP Server is the connector that makes the data reachable from Claude.